An organization hoping to deploy its own Model Context Protocol (MCP) registry by reusing the official registry's code should know that the code was not meant for that. It supports just one instance, the official one at `registry.modelcontextprotocol.io`, and external deployments are not its intended use. Nor has the MCP Registry Working Group promised an enterprise-ready or reusable implementation. The code in question lives in the modelcontextprotocol/registry repository.